Rafael has a carefully tuned Claude Code CLI setup with project instructions, two MCP servers, several hooks and skills, and a list of permission rules. He has blocked out an afternoon to rebuild it all in the Code tab of the Claude Desktop app.

For local sessions there is nothing to rebuild, because Desktop and the CLI read the same configuration files. Both use the project's `CLAUDE.md` and `CLAUDE.local.md` files. MCP servers configured in `~/.claude.json` or `.mcp.json` work in both, and hooks and skills defined in settings apply to both. Settings in `~/.claude.json` and `~/.claude/settings.json` are shared, so permission rules, allowed tools, and other settings in `settings.json` apply to his Desktop sessions.

Some settings keys behave differently in the Code tab, which is worth checking if Desktop acts differently from his terminal.